@userinfobot is the Telegram bot to use when a numeric user ID has to be found by hand for the Telegram plugin for Claude Code. If the person messages @userinfobot, it replies with their ID. Forwarding any of that person's messages to @userinfobot also works. The manual lookup is not needed for senders approved through pairing, the plugin's code-based approval flow, because pairing captures the ID automatically.